# Design note: decoding structured outputs responses across four Claude SDKs

**Background.** Our services call the Claude API with structured outputs, sending a raw (plain JSON) schema so that the response follows it. The JSON comes back as a string in a text content block. This note records how each language gets at it.

**C#.** After `client.Messages.Create`, locate the first `TextBlock` among the block values and parse its text as a `JsonElement`:

```csharp
if (response.Content.Select(block => block.Value).OfType<TextBlock>().FirstOrDefault() is { } textBlock)
{
    var contact = JsonSerializer.Deserialize<JsonElement>(textBlock.Text);
}
```

**Java.** The result of `client.messages().create(createParams)` is streamed down to its first text block, and Jackson parses the string into a `JsonNode` tree:

```java
String json = client.messages().create(createParams).content().stream()
    .flatMap(contentBlock -> contentBlock.text().stream())
    .findFirst()
    .orElseThrow()
    .text();
JsonNode contact = new ObjectMapper().readTree(json);
```

**Go.** Range over `message.Content`, type-switch for `anthropic.TextBlock`, and unmarshal into a struct. We keep the struct's `json` tags identical to the property names in the schema:

```go
type ContactInfo struct {
	Name  string `json:"name"`
	Email string `json:"email"`
}

for _, block := range message.Content {
	switch variant := block.AsAny().(type) {
	case anthropic.TextBlock:
		var contact ContactInfo
		json.Unmarshal([]byte(variant.Text), &contact)
	}
}
```

**TypeScript.** With `client.messages.parse()` and the `jsonSchemaOutputFormat()` helper, we read `response.parsed_output` directly. Its static type depends on how the schema was declared: `as const` gives a type inferred from the schema, whereas an imported or generated schema leaves it as `unknown`.

**Consequence.** The C# and Java code above yields generic JSON values (`JsonElement` and `JsonNode`), and the Go code yields a typed struct. TypeScript services with fixed schemas declare them with `as const` to get the inferred type.